An internal auditor is preparing questions for a meeting on AI in finance. She wants an example of how a firm lets someone check afterward what an AI system did and why it did it.

Anthropic's August 6, 2026 article on its partnership with Millennium gives one. It says that Millennium's digital risk analyst, an AI teammate for risk managers built with Claude, provides secure, auditable analysis in three ways:

1. It logs its reasoning.
2. It tests its actions in sandboxed environments, meaning isolated settings.
3. It requires human experts to evaluate and approve its decisions.

For her notes, the log is the part that leaves a record to review, and the approval requirement is the part that keeps a person responsible for accepting a decision. The characterization of the analysis as secure and auditable is Anthropic's claim, and she should cite it that way.